To keep things tidy, a developer at a biotech startup split the Claude Desktop settings in two. Shared values such as `allowedEgressHosts` stayed in the MDM (mobile device management) profile, and her new settings service returned only the parts that differ per person. After rollout, the shared egress list no longer applied.

Her service is a bootstrap server, and its response isn't merged over MDM. A bootstrap-settable key that the response omits is treated as unset, not inherited from MDM. The response must include every key that should be applied, so she builds each profile from a shared base in her Node.js handler:

```js
const BASE = {
  inferenceProvider: "gateway",
  inferenceGatewayBaseUrl: "https://YOUR_GATEWAY_HOST",
  inferenceGatewayAuthScheme: "bearer",
  allowedEgressHosts: ["pypi.org", "registry.npmjs.org"],
};
const PROFILES = {
  default: { ...BASE, inferenceModels: ["claude-sonnet-5"] },
};
```